**Testing a new Agent Skill**

An Agent Skill, a folder of instructions and resources that an agent loads on demand, should be tested on real tasks once it is installed, according to Anthropic. If the skill doesn't trigger, Anthropic's advice is to refine its description. The description is the part of the SKILL.md file that says what the skill does and when to use it. Testing is the last of the five creation steps in the article "Building agents with Agent Skills."